**Q: I've got a Zoom `eventSubscriptionId`. I figured subscribing is a POST to the path with that ID. Is it?**

It is a PATCH. In the Zoom Marketplace API, as listed in the Zoom plugin's reference in Anthropic's knowledge-work-plugins repository, the path `/marketplace/app/event_subscription/{eventSubscriptionId}` has two operations:

```
PATCH  /marketplace/app/event_subscription/{eventSubscriptionId}
DELETE /marketplace/app/event_subscription/{eventSubscriptionId}
```

PATCH subscribes an event subscription, and its operation ID is `subscribeEventSubscription`. DELETE deletes an event subscription, and its ID is `deleteEventSubscription`. The reference lists no POST on this path. POST belongs to the shorter path without an ID, `/marketplace/app/event_subscription`, where it creates an event subscription (`createEventSubscription`).